An automated test service should have no way to touch the resources of a live application on Claude Models on Google Cloud (Anthropic managed). Splitting the two into different workspaces of one project keeps the resources apart, but it doesn't restrict who can read, use or manage them. Putting the live application's resources out of the service's reach calls for keeping them in a separate Google Cloud project.